A podcast network's show-notes generator worked nicely when a producer tried it on claude.ai: it fetched a text-processing library and cloned a public repository of templates. Once an engineer moved it into the company's backend through the Claude API, both steps failed.

The generator is an Agent Skill, a folder of instructions and scripts. Skills run in a code execution environment that offers filesystem access, bash commands, and code execution, but what they can download depends on the platform:

* **claude.ai:** packages can be installed from npm and PyPI, and GitHub repositories can be pulled.
* **Claude API:** no network access, and no package installation at runtime.

For the API version, the engineer can bundle the templates as files in the Skill directory. The library should be listed in `SKILL.md` and confirmed as available in the code execution tool documentation.